`mcp-tunnel` plays two roles in the Helm command that prints the certificate authority (CA) fingerprint of a Claude Enterprise MCP tunnel: it names the namespace after `-n`, and it names the secret after `get secret`.

```bash
kubectl -n mcp-tunnel get secret mcp-tunnel -o jsonpath='{.data.ca\.crt}' | base64 -d |
  openssl x509 -noout -fingerprint -sha256 | cut -d= -f2 | tr -d : | tr A-F a-f
```

When an install has another install name, that name replaces `mcp-tunnel`. The command is for release 3.0.0 or later, without your own server certificate.